Thomson Reuters was, at the time of Anthropic's case study, expanding its use of Claude by exploring agent frameworks for complex tax workflows and computer vision capabilities to help its editorial teams curate content more efficiently. CTO Joel Hron said, "Our editorial workforce spends significant time building and curating content—we see tremendous potential to accelerate these processes with Anthropic’s computer vision and tool use capabilities."